**Q: Can a chart in the S&P Global earnings preview use made-up placeholder values when data is thin?**

No. The earnings-preview-single skill, in the S&P Global plugin of Anthropic's financial-services repository, requires every chart to be populated with actual MCP data, and its guideline ends with "Never fabricate." MCP data here means results from the two MCP data sources that the skill permits: Kensho Grounding MCP (`search`) and S&P Global MCP (`kfinance`). The rule covers every chart in the HTML report, including the quarterly revenue and diluted EPS chart, the margin trends chart and the P/E comparison with competitors.